**Validating an MCP OAuth credential held in a vault**

When an MCP OAuth credential in a vault needs to be validated, the beta Claude API for vaults provides a dedicated endpoint for the job. The client takes the path of the single credential, made from the vault's ID and the credential's ID, appends one more segment, and sends a `POST` request. The appended segment is `mcp_oauth_validate`, which gives this full call:

```
POST /v1/vaults/{vault_id}/credentials/{credential_id}/mcp_oauth_validate
```